The connect token of a Claude Enterprise MCP tunnel authenticates the tunnel client's outbound connection, and by itself it gives a thief limited reach. The thief can divert requests to a tunnel client they run, and those requests can fail. The TLS session between Anthropic and your proxy still keeps the contents unreadable. The risk grows if the thief also holds a setup token, since the pair lets them add their own certificate authority (CA) and impersonate your proxy. Revoke the setup token when setup is done, on Helm or on Docker Compose.